**Turning off or deleting a plugin you created with Claude**

*How do I pause a plugin I made with Claude? And how do I get rid of it for good? A friend's instructions mention a toggle I don't see.*

Both actions start by opening the plugin from the your plugins page in claude.ai or the Claude desktop app, and the labels can vary. To disable it, turn off the plugin's toggle, or select **Disable** in its menu; use whichever the page shows, which explains why your screen may not match your friend's. To delete it from your account, open the plugin's menu and select **Remove** or **Delete**, depending on which one the menu lists.